Recipients don't need to be existing Claude users, or paying ones, to read a chat shared with them by email. A newcomer follows the link to a sign-up page where their address is prefilled, creates a free account and arrives at the chat. One mistake blocks them: if the invite went to one address and they use Google or Apple sign-in with another, the account doesn't match the exact invited email, and Claude shows "You need access."